**Is the Skills API the only way to get custom skills into Claude Managed Agents? Ours are already committed to GitHub.**

There is a second route: skills can live in your codebase. When a session mounts a repository through the `github_repository` resource, Managed Agents scans the `.claude/skills` directory at the root of that repository at session start, and every skill it finds there becomes available to the agent.

This works in cloud sandboxes only. Self-hosted sandboxes don't support `github_repository` resources, so a session running in one can't load repository skills. Keep in mind as well that repository skills are agent instructions that load with no review step, so mount only repositories you trust.